An environment can stand between an agent and its tunneled MCP server. While you build a session for an MCP tunnel (research preview on Claude Platform), the Claude Console has you pick an environment, and it may then warn that this environment blocks MCP servers; the quickstart refers that situation to Use the tunnel in an agent. The environment is chosen ahead of the final **Create session** click. All of it takes place on the Sessions page at `platform.claude.com/sessions`.